# Review of a rollout plan for Claude Desktop on 3P

The plan under review covers Claude Desktop on third-party (3P) in two environments. It makes three assumptions, and each needs a correction.

> **Plan, item 1:** "Our bootstrap server's response omits the telemetry keys, so crash reports and product analytics will flow to Anthropic."

The opposite happens. When a bootstrap server supplies the configuration, essential telemetry (crash, error, and performance reports) and non-essential telemetry (product analytics) are both off until the response says otherwise. The response has to set `disableEssentialTelemetry` to `false` to enable crash reports. To send product analytics, set both that key and `disableNonessentialTelemetry` to `false`.

> **Plan, item 2:** "In the environment where all sessions run on a server and none on the device, we'll set both keys to `true`."

Neither key applies in that deployment. The app already sends Anthropic no product analytics and no crash, error, or performance reports there. The item to check is the server. Where it sends Anthropic a usage report and accepts counts from the app, it receives the number of app starts and failures, and it includes the totals in that report.

> **Plan, item 3:** "Once the Anthropic connections are off, devices talk only to the inference provider."

Turning those connections off leaves some traffic to other hosts in place. The virtual machine used for tasks looks for its own updates directly. For Code sessions, the app reaches hosts that the Locked down profile, the complete configuration for turning connections off, names.